Sam, an indie game developer, leaves Claude Code running unattended over the weekend. He would accept a pause of an hour or two for his plan's allowance to come back, but he doesn't want the job parked for days waiting on the weekly reset.

`CLAUDE_CODE_RETRY_WATCHDOG_MAX_USAGE_LIMIT_WAIT_MS` fits this. With `CLAUDE_CODE_RETRY_WATCHDOG` set, it is the longest time in milliseconds that one request waits for the plan's usage limit, such as the session or weekly limit, to reset. There is no cap by default, and it needs Claude Code v2.1.301 or later.

```bash
export CLAUDE_CODE_RETRY_WATCHDOG=1
export CLAUDE_CODE_RETRY_WATCHDOG_MAX_USAGE_LIMIT_WAIT_MS=7200000
```

If the reset lies more than these two hours away, the request fails at once. The exceptions are when usage credits have room or the API couldn't check them. Then the request is retried, and it fails if the cap passes before it succeeds.